# Questions and Answers on Type Names in the Claude Messages API

*What value does `AvailableToolsLimitExceededErrorDetails` contain?*
The object has an `error_code` field, and its value is always `"available_tools_limit_exceeded"`.

*How many error codes exist for bash code execution tool results?*
There are five, collected in `BashCodeExecutionToolResultErrorCode`. They are `"output_file_too_large"`, `"execution_time_exceeded"`, `"too_many_requests"`, `"unavailable"` and `"invalid_tool_input"`.

*What is a browser `Config` object for?*
The Claude Messages API gives tools in its browser toolset their own objects for config overrides, each named after the tool it applies to:

| Tool | Config override object |
|---|---|
| `close_tab` | `BrowserCloseTabConfig` |
| `double_click` | `BrowserDoubleClickConfig` |
| `file_upload` | `BrowserFileUploadConfig` |

*How does a `Config` object differ from an `Input` object?*
The `close_tab` tool shows the difference. `BrowserCloseTabConfig` holds the tool's config overrides, while `BrowserCloseTabInput` holds the argument of a call to the tool.

*What does `close_tab` need in order to run?*
It needs a single string, `tab_id`, which identifies the tab to be closed. `BrowserCloseTabInput` has no other field. With an illustrative value, the entire input is:

```json
{ "tab_id": "tab_b" }
```

*Do type names and their literal values use the same spelling?*
They follow different conventions. Type names such as `BrowserCloseTabInput` and `AvailableToolsLimitExceededErrorDetails` join capitalized words, while literal values such as `close_tab` and `"available_tools_limit_exceeded"` are lowercase with underscores.